# How to Capture Session Audio and Convert It to MP3 with the Zoom Video SDK for Linux

These steps follow the Zoom plugin's Video SDK Linux guide, kept in the `anthropics/knowledge-work-plugins` repository. In the code, `video_sdk_obj` is the SDK object.

**Step 1. Get the audio helper.** Calling `getAudioHelper()` returns an `IZoomVideoSDKAudioHelper`. It offers `startAudio()`, `stopAudio()`, `muteAudio(true)`, `subscribe()` and `unSubscribe()`. Of these, `subscribe()` is the call meant for raw data callbacks.

**Step 2. Subscribe from a callback.** Place the subscription in `onSessionJoin` or in `onUserAudioStatusChanged`.

```cpp
IZoomVideoSDKAudioHelper* audioHelper = video_sdk_obj->getAudioHelper();
audioHelper->subscribe();
```

**Step 3. Read the audio as it arrives.** Once subscribed, the application receives audio in callbacks such as `onMixedAudioRawDataReceived`, which carries the mixed audio of all participants. The argument is an `AudioRawData` object. Its `GetBuffer()` method returns 16-bit PCM audio, and four further methods give the buffer length, the sample rate, the number of channels and a timestamp.

```cpp
virtual void onMixedAudioRawDataReceived(AudioRawData* data_) override {
    char* buffer = data_->GetBuffer();       // PCM 16-bit
    unsigned int len = data_->GetBufferLen();
    unsigned int sampleRate = data_->GetSampleRate();
    unsigned int channels = data_->GetChannelNum();
    unsigned long long timestamp = data_->GetTimeStamp();
}
```

**Step 4. Convert the PCM file.** With the raw audio in a file named `output.pcm`, the guide produces an MP3 using ffmpeg:

```bash
ffmpeg -f s16le -ar 32000 -i output.pcm output.mp3
```

The command reads `output.pcm` and writes the result to `output.mp3`.